A developer who needs cached prompts, thinking, cited answers, or structured outputs from Claude on AWS-managed infrastructure can get all four in one place. That place is Claude in Amazon Bedrock, called through its `bedrock-mantle` endpoint. Requests use the Messages API and go to `/anthropic/v1/messages`, in the same shape used with the Claude API. The beta feature Resumable Messages is also among the things `bedrock-mantle` supports.